**Q: Message threads or prompt caching for a chat app on the Claude API? I assumed they were two ways of doing one job, so I should pick one.**

They do different jobs, and a thread is used on top of caching. A message thread lets every call after a conversation's first send only its new messages, which lowers time to first token (TTFT) as your client sees it on those later calls. The thread itself caches nothing, and the model still reads the whole conversation. Prompt caching is what lets a call skip reprocessing the prompt's prefix.

Keep caching enabled when you add a thread. Measure it that way too: the comparison that matters is caching alone against caching plus a thread.